**No direct fallback when your fetch server is unavailable**

If your own MCP server handles page fetching for Claude Desktop on third-party (3P) and isn't connected, a fetch fails instead of going out directly. The same absence of a fallback holds when Web Fetch is switched off altogether. That occurs for a user who has the server's connector turned off in their app, when the routing value is unreadable, or when two or more server entries each claim `WebFetch`. The routing value is the `replacesBuiltinTools` key in `managedMcpServers`, written like `"replacesBuiltinTools": { "WebFetch": "fetch_page" }`.